An administrator who doesn't want people running Claude Code with most prompts and safety checks disabled can block that option through managed settings. The permission mode in question is `bypassPermissions`, in which tool calls execute immediately. The key that blocks it is `permissions.disableBypassPermissionsMode`, and the value to give it is the string `"disable"`.